A primary school teacher made a gold star animation for the staff Slack. It is one flat yellow shape on a plain background, and she wants it to look richer.

The slack-gif-creator skill in Anthropic's anthropics/skills repository gives concrete advice for adding depth and interest, since it wants graphics to look polished and creative rather than basic. For depth, it advises gradient backgrounds and layering several shapes, such as a smaller star inside a star. For interest, it advises adding highlights, rings or patterns to a plain circle, and giving a star a glow by drawing larger, semi-transparent versions behind it. It also suggests combining shapes: stars with sparkles, circles with rings.

The background helper, which makes a vertical gradient, is imported like this:

```python
from core.frame_composer import create_gradient_background
```

Her star could gain a gradient behind it, a glow, a smaller inner star and a few sparkles.